To change which Claude models and effort levels a role or an organization can use, an admin on an Enterprise plan opens Admin settings and goes to the model settings page. The controls found there for model and effort access are what Anthropic named model entitlements, a feature that the Claude changelog announced as a beta on July 1, 2026.